# Comparing the permission-style hook events in Claude Code

Several Claude Code hook events answer a question of the form "may this go ahead?" through the nested `hookSpecificOutput` object. Their vocabularies differ.

| Event | Field | Values |
| :- | :- | :- |
| `PreToolUse` | `permissionDecision`, with `permissionDecisionReason` | allow, deny, ask, defer |
| `PreModelSwitch` | `permissionDecision`, with `permissionDecisionReason` | allow, deny, ask |
| `PreSkillShellCommand` | `permissionDecision`, with `permissionDecisionReason` | The hook can only block |
| `PermissionRequest` | `decision.behavior` | allow, deny |
| `PermissionDenied` | `retry` | `true` tells the model it may retry the denied tool call |

Two exceptions qualify the table. `PreModelSwitch` and `PreSkillShellCommand` accept the top-level `decision` field as well, and for a model switch `decision: "block"` cancels it. Claude Code disregards `retry: true` for no-verdict denials.

Rewriting a tool's input uses the same field name, `updatedInput`, at two depths. For `PreToolUse` it sits directly under `hookSpecificOutput` and replaces the tool's arguments before the tool runs. For `PermissionRequest`, which answers a permission request on the user's behalf, it sits inside the `decision` object:

```json
{
  "hookSpecificOutput": {
    "hookEventName": "PermissionRequest",
    "decision": {
      "behavior": "allow",
      "updatedInput": {
        "command": "npm run lint"
      }
    }
  }
}
```

Changing a result after the fact is a job for `PostToolUse`, whose `updatedToolOutput` replaces what the tool returned. That field has limits in a Cowork cloud session.